Handling the Claude API monthly spend cap as its own case takes a language-specific name, because the latest SDKs give each error code a class or constant derived from the code. Go code uses `anthropic.ErrorCodeEnforcedSpendLimitReached` and Rust uses `ErrorCode::EnforcedSpendLimitReached`. Java has `com.anthropic.models.EnforcedSpendLimitReachedException`, PHP has `Anthropic\EnforcedSpendLimitReachedException`, and C# has `Anthropic.Models.AnthropicEnforcedSpendLimitReachedException`. The `Error` suffix appears in Python's `anthropic.EnforcedSpendLimitReachedError`, TypeScript's `Anthropic.EnforcedSpendLimitReachedError` and Ruby's `Anthropic::EnforcedSpendLimitReachedError`. All eight stand for `enforced_spend_limit_reached`.